# Questions and Answers: Claude Platform Beta Organization Analytics API

**Which way are results sorted when no direction is given?**
That depends on the sort field. The direction type, `BetaAnalyticsOrder`, is `"asc"` or `"desc"`. It defaults to `asc` for the endpoint's sort column, but when `order_by` names a metric the default is `desc`, a top-N ranking. The direction governs `order_by`, or the endpoint's default sort field if `order_by` is left out.

**What does a row mean once plugin activity is grouped?**
Each row becomes one cut: (plugin, user) under `group_by[]=user_id`, (plugin, group) under `rbac_group_id`, or (plugin, product) under `product`. The row's flat `user_id`, `rbac_group_id` or `product` key identifies the cut, and its counts apply to that cut alone.

**Do all products appear in plugin activity?**
No. The plugin activity endpoint has only three products: `cowork`, `claude_code` and `chat_cowork_unified`.

**Where is a connector's Office Agent activity reported?**
`BetaAnalyticsConnectorOfficeMetrics` gives one connector's Office Agent metrics for a given day, broken out by Office product. For the metrics within one Office product, the object is `BetaAnalyticsConnectorOfficeProductMetrics`.

**What values does the inference geo filter accept?**
`BetaAnalyticsInferenceGeoFilter` has three: `"global"`, `"not_available"` and `"us"`.

**Which providers can a federated actor have?**
A federated actor is one of the kinds of identity to which a row's usage can be attributed. Its provider type, `BetaAnalyticsFederatedActorProvider`, is a union with four members: `BetaAnalyticsFederatedActorAWSProvider`, `BetaAnalyticsFederatedActorAzureProvider`, `BetaAnalyticsFederatedActorGCPProvider` and `BetaAnalyticsFederatedActorOIDCProvider`.